# How to fetch a Managed Agents session resource with curl

These steps retrieve one resource of a Managed Agents session (beta) directly from the Claude API at `api.anthropic.com`, using the Get Session Resource endpoint.

**1. Set three shell variables.** `SESSION_ID` holds the session's ID, `RESOURCE_ID` holds the resource's ID, and `ANTHROPIC_API_KEY` holds your Anthropic API key.

**2. Send the request.**

```bash
curl https://api.anthropic.com/v1/sessions/$SESSION_ID/resources/$RESOURCE_ID \
    -H 'anthropic-version: 2026-10-21' \
    -H 'anthropic-beta: managed-agents-2026-04-01' \
    -H "Authorization: Bearer $ANTHROPIC_API_KEY"
```

The key travels as a bearer token in the `Authorization` header. The two other headers form the pair that Anthropic's example requests for this endpoint send together: the beta value `managed-agents-2026-04-01` and the API version `2026-10-21`. The two values contain different dates, so copy each one exactly. The `Authorization` header is in double quotes so that the shell expands the variable, while the fixed headers use single quotes.

**3. Read the 200 response.** When the resource is a GitHub repository, Anthropic's sample response has seven top-level fields: `id`, `created_at`, `mount_path`, `type`, `updated_at`, `url` and `checkout`. The `type` field holds `"github_repository"`.

**4. Check the identifier and times.** The sample's `id` is `sesrsc_011CZkZCKr6eXym1gWMPdQiu`, which starts with the prefix `sesrsc_`. Its `created_at` and `updated_at` fields are timestamps, and both read `2026-03-15T10:00:00Z` in that sample.